Counting words and multiplying by a guessed factor is how an online auction site estimates the length of each lot description that Claude streams to sellers. The developer would rather record the real figure.

The reply's usage data includes it. In the Anthropic PHP SDK, `MessageAccumulator` collects the stream's events into a final message that carries usage, and the number of generated tokens is the camelCase property `outputTokens`. This example needs SDK v0.5.0 or later:

```php
use Anthropic\Lib\Streaming\MessageAccumulator;

$stream = $client->messages->createStream(
    model: 'claude-opus-5-6',
    maxTokens: 64000,
    messages: [['role' => 'user', 'content' => 'Describe a vintage brass lantern']],
);

$accumulator = MessageAccumulator::forMessages();
foreach ($stream as $event) {
    $accumulator->accumulate($event);
}
if (!$accumulator->isComplete()) {
    throw new RuntimeException('The stream ended early');
}

$message = $accumulator->message();
echo $message->usage->outputTokens, "\n";
```

The `isComplete()` check keeps the count from being read off a stream that ended early.